An engineer who supports a crypto company's finance team is writing setup notes before his colleagues start using the TRES Finance Plugin for Claude Code. He has three blanks to fill: which address the plugin talks to, whether it reports on how it is used, and where the vendor's privacy terms can be read.

The plugin's marketplace listing answers each one. The TRES Finance Plugin connects to the hosted TRES Finance MCP server, the service that links Claude Code to TRES Finance, and the address shown is ai.tres.finance. On usage reporting, the listing states that the plugin "collects no usage telemetry," so he records that as the listing's claim. For the privacy terms, the listing points to https://tres.finance/privacy-policy/, and he copies that link into his notes.